**Q: Am I right that who wrote a document is the biggest factor when Brand Voice ranks what it discovers?**

No, authorship comes third. The ranking algorithm in the discover-brand skill of Tribe AI's Brand Voice plugin applies five factors in order of priority. Recency, or how recently a document was updated, leads with a weight of 30%. Explicitness, or how directly it defines the brand voice, follows at 25%. Authority, the organizational standing of the author, carries 20%. Specificity (15%) and cross-source consistency (10%) complete the five, as the composite formula shows:

```
final_score = (recency × 0.30) + (explicitness × 0.25) + (authority × 0.20)
            + (specificity × 0.15) + (consistency × 0.10)
```